Sales-operations analyst Ravi clicks approve dozens of times a day when Claude reads from the customer database, and one slow report keeps running out of time. He passes both complaints to his administrator.

In Claude Desktop on 3P (third-party deployments), approvals and timeouts for MCP (Model Context Protocol) tools are set by four managed-configuration keys in the Connectors category. `mcpPersistentAlwaysAllowEnabled` is "Allow persistent tool approvals", and tools that write have their own key, `mcpWriteToolsAlwaysAllowEnabled` ("Allow persistent approvals for write tools"). `mcpScheduledTaskApprovalLifetimeDays` is "Scheduled-task tool approval lifetime". The slow report points to `mcpToolTimeoutSec` ("MCP tool call timeout").

The administrator may set any of them with the Admin Console, which all four also work with. Unless a label in a key's entry says otherwise, an MDM (mobile device management) profile, the local configuration file or a bootstrap server works as well.